**The `pager` gap in oncall-kit's run1-webshop example**

The fictional run1-webshop example in anthropics/oncall-kit shows a partial probe failure being recorded as a gap rather than papered over. Its `pager` capability uses a read-only key that read the last 5 incidents without trouble but received a 403 when listing services, because the key lacks service scope. `STACK.md` states the consequence: the routing tree relies on Slack group handles, not pager escalation policies. It also states the remedy: "scope the key, then regenerate this file."